A developer who wants to write a custom agent loop, or who needs fine-grained control, is best served by prompting the model directly, which is what Anthropic's Messages API provides. When the job is instead a long-running task or asynchronous work, the better fit is an agent harness that comes pre-built, can be configured, and runs in managed infrastructure. That second option is called Claude Managed Agents.